# How to edit a Claude Tag Bundle's text and Plugins

A Bundle in the Claude Tag beta organization API carries a name, a description, instructions and a list of Plugins, among other things, and can be attached to Slack channels and workspaces. These steps cover changing the text fields and the Plugin list.

**1. Send only the text fields that should change.** Update Bundle is a partial update, so any field missing from the request keeps its value. Either null or an empty string clears `description` or `instructions`. This request removes the description and leaves the name and instructions alone:

```
POST /v1/organizations/claude_tag/bundles/{bundle_id}

{"description": null}
```

**2. Expect new instructions to reach new sessions only.** A session that begins after the update works from the changed instructions. One that was already running continues with the instructions it had when it started.

**3. Send the complete Plugin list.** In Update Bundle Plugins, `plugin_ids` replaces the whole list. To add a single Plugin, first read the current identifiers with `GET /v1/organizations/claude_tag/bundles/{bundle_id}/plugins`, then send them together with the new one. A Plugin being added has to be available to the organization, whereas one that the Bundle already holds can always stay. Omitting `plugin_ids` changes nothing, and null or an empty list clears the list:

```
POST /v1/organizations/claude_tag/bundles/{bundle_id}/plugins

{"plugin_ids": []}
```

**4. Account for other writers and for claude.ai.** When two updates are made through either endpoint, the later one wins. Some Bundles are managed in claude.ai, and an attempt to update one of them returns 400. Both rules also hold for Update Bundle Repositories.